The executor-advisor pattern and the orchestrator-worker pattern are the two common forms of multimodel strategy on Claude Platform. A multimodel strategy pairs a lower-cost model with a frontier model so that most tokens are billed at the lower rate. In the first pattern, an executor model escalates its hard decisions to an advisor model. In the second, an orchestrator model delegates bulk work to lower-cost worker models. Each pattern assigns distinct roles to the models in the pair.